The model-update skill, published by Anthropic in the GitHub repository anthropics/financial-services, organizes the refresh of a financial model as a workflow of six steps:

1. Identify What Changed
2. Plug New Data
3. Revise Forward Estimates
4. Valuation Impact
5. Summary & Action
6. Output

The order runs from finding the reason for the update, through the numbers and the valuation, to the finished deliverables.